When a Kubernetes cluster running Claude Managed Agents self-hosted sandboxes pulls its dispatcher and sandbox images from `us-docker.pkg.dev/anthropic-public-registry/sandboxes`, the tag on both is the release's version. No one has to type that tag in: it comes from the version of the Helm chart being installed, which is the same number as the release. The chart that works this way is `cma-sandboxes`, so picking a chart version also picks the image tag unless the settings override it.